Priya maintains a lab-sample tracker that renders inside Claude. It loads fine, but her new "Open beside chat" button does nothing except log an invalid params error.

The tracker is an MCP App, and the button's handler calls `requestDisplayMode` from the MCP Apps SDK with the mode `sidebar`. The SDK defines the values `inline`, `fullscreen`, and `pip`. Passing any value that it doesn't define makes the call reject with an invalid params error. A refusal looks different: when Claude refuses a valid request, the call resolves with the existing mode of the view, the rendered instance of the app's UI.

She changes the requested mode to `fullscreen`, the mode that Claude reports for both the side panel and full screen. The request needs a recent click or key press in the view, and the view must have focus. She compares the returned `mode` with `fullscreen` to confirm that Claude granted it.